The `build-zoom-contact-center-app` skill chains with four other skills in the partner-built Zoom plugin. For auth and in-client app identity, it points to `zoom-apps-sdk` and `oauth`. For Zoom Contact Center REST workflows, it points to `rest-api`. For cobrowse on web voice and chat channels, it points to `cobrowse-sdk`. Each is linked by a relative path such as `../oauth/SKILL.md`.